Step three of a wine distributor's on-call runbook reads: "If the status is not 400, the encryption key is fine." During a key outage, an engineer saw a plugin download fail with `503`, trusted the runbook, and went looking elsewhere.

That step is wrong for the Plugins API on Claude Enterprise. While a customer-managed encryption key is unavailable, archive downloads, plugin creates, version creates, and served-version changes return `400` with `cmek_key_disabled` or `cmek_key_network_blocked`, but any of the affected requests can also return `503`. That includes reads, lists, and deletes of library marketplace plugins. A `503` therefore does not rule the key out. It does not prove a key problem either, since `registration_pending` (files stored, skills not yet available to members) is also a `503`. The runbook should send the engineer to check the key in both cases.